# Incident review: a Claude Sonnet 5.5 coding agent refused a user's correction

This review describes an example failure in an interactive agent built on the Claude API.

**What happened.** While the agent was reading files, the user typed, "Skip the legacy folder." Claude Sonnet 5.5 replied that a tool result contained text posing as a message from the user, and asked for confirmation. In another session it ignored a similar message.

**Background.** Indirect prompt injection means malicious instructions that reach a model through tool results or other content it reads during a task. Claude Sonnet 5.5 is trained to resist it, and it sometimes mistakes a real mid-task message for an attack. This can occur when the message sits inside a `tool_result` block, or arrives as a mid-conversation system message directly after a tool result.

**Contributing factors.** The known triggers all put text right after tool results: a token countdown after each result, users messaging partway through a multistep turn, and instructions or context added on every step. The harness (the code running the tool loop) had two of them. It appended "tokens remaining" after every tool result, and it pasted typed input into the newest `tool_result`, the placement the model misreads most often.

**Fixes.**

1. Typed input now travels as part of a user turn, in its own text block:

```text
user message
  tool_result block(s)
  text block: "Skip the legacy folder."
```

2. The homemade countdown was removed, because sessions where users can type mid-turn shouldn't carry a harness token or budget countdown after tool results.

**Follow-up.** Task budgets, a beta feature, add a similar countdown but haven't been seen to cause this misread. If the team adopts them and the behavior shows up again, the next test is a session with no task budget.